# How to delete a Claude Free, Pro or Max account

These steps close a consumer Claude account, meaning one on a plan such as Claude Free, Pro or Max, including an account on one of those plans that uses Claude Code.

**Before you start.** Account deletion is permanent. Once the account is gone, you no longer have access to your saved chats. If you want to keep your data, Anthropic recommends exporting it before you delete the account.

**If you pay for Pro or Max,** the account cannot be deleted right away. Three things happen in order:

1. You cancel the subscription from your Billing settings.
2. You wait until your current subscription period ends.
3. You go ahead with deletion once the subscription has lapsed.

Cancelling the subscription and deleting the account are two separate actions, and the waiting period sits between them. These preliminary steps apply to accounts with a paid Pro or Max subscription.

**Deleting the account.**

1. Log in to Claude.
2. Click your initials or name in the lower left corner.
3. Select "Settings."
4. On the Settings page, select "Account."
5. Click "Delete Account."
6. Follow the prompts.

A Pro subscriber who decides to leave in the middle of a subscription period would therefore open Billing and cancel, export any data worth keeping before the deletion, and return to Settings > Account after the period has ended to click "Delete Account."